**`PreToolUse` hooks for shell commands in Code Mode**

A `PreToolUse` hook that allows or blocks shell commands in Claude Code should check each part of a command, the way Bash permission rules do. This matters in Code Mode, the experimental feature in which Claude writes JavaScript to make tool calls. There, a `git push` run in a folder named `app` can reach the hook in this form:

```bash
cd 'app' && git push
```

A hook that looks only at the start of that string finds `cd` rather than `git push`.